`scheduler.max_concurrent_turns` is a setting on a self-hosted Claude Managed Agents server, and it bears on how many dynamic workflow agents that server runs simultaneously. Dynamic workflows, which are in beta, let an agent handle a large task by writing a script that starts many agents and combines their results. When `scheduler.max_concurrent_turns` is left at its default, each server runs up to 128 of these workflow agents at once. The figure of 128 is stated per server.